**Q: Our Zoom Team Chat bot is going to post build results. I'd like a sentence of summary, a few labelled values like branch and duration, a retry button and a screenshot. Which pieces of the chatbot message handle each of those?**

Each one maps to a block type in the `content.body` array of the message card, the JSON structure that Zoom Chatbot API messages use. The team-chat skill in the partner-built Zoom plugin for Claude lists four kinds:

- `message` blocks hold text, which suits your summary sentence.
- `fields` blocks hold key/value rows, such as branch and duration.
- `actions` blocks hold buttons, including your retry button.
- `attachments` blocks hold images or links, which covers the screenshot.

The card's title sits separately, in `content.head`.